An importer of ceramic tiles compares the invoices in her payments account with those in her books, and none of the numbers line up. The invoice-chase skill in Anthropic's small-business plugin explains why: Airwallex numbers its invoices itself, in the style `INV-XXXX-0002`, and those numbers do not match a ledger invoice. The ledger invoice number stored in each invoice's `metadata` does match, so the skill tells Claude to match on `metadata` first.

Some invoices have no `metadata`, and subscription-generated invoices often lack it. In that case the skill tells Claude to resolve the invoice's `billing_customer_id` with the `retrieve_billing_customer` tool and then match on customer plus amount plus due date. The importer's subscription invoices are the ones likely to need this second route.